**Some entries from TRES Finance never showed up in our ERP. I think the Post-Sync report can isolate those. Correct?**

Correct. Failed sync investigation is one of the uses that the report catalog of the tres-report-advisor skill, part of the TRES Finance plugin for Claude Code, gives for ERP Post-Sync (`POST_SYNC_JOURNAL`). The method is to filter on status = "failed". The export's key columns include Sync Status and Error Message. Two further uses are listed for the same report: sync reconciliation, in which the export is compared against the ERP, and an ERP audit trail.